# The Dependency Layer of the `anthropic` Python SDK 1.x

Version 1.x of the `anthropic` Python SDK, the client library for the Claude API, changes two things underneath application code: the oldest interpreter it supports and the library that carries its HTTP traffic. A project leaving 0.x therefore starts with its manifests.

The minimum interpreter is now Python 3.10. A project that supports anything older has to raise its declared floor and adjust its CI matrix, the list of Python versions that its automated tests run on. That change accompanies moving the `anthropic` requirement to 1.x and regenerating the lockfile.

For HTTP, the SDK has moved from `httpx` to `httpx2`. The new package is a maintained fork of `httpx` by that library's original author. Pydantic publishes it at `github.com/pydantic/httpx2`, and its releases are on the 2.x line. Because the name differs from a familiar one by a single character, a supply-chain scanner or a human reviewer may suspect a typosquat, meaning a lookalike package that exploits misspellings. It is the SDK's own dependency and is legitimate.

The switch reaches application code wherever HTTP objects cross the SDK boundary. Anything handed to the SDK or returned by it, including a custom transport, an auth flow or an event hook, must be built on `httpx2`. A project whose own modules import the package should declare it with the requirement `httpx2>=2.0`.

One package leaves during the upgrade. `httpx-aiohttp` should be dropped from the project and can be removed from an existing environment:

```bash
pip uninstall httpx-aiohttp
```

A quick import confirms an environment where 1.x is installed:

```bash
python -c "import anthropic, httpx2; print(anthropic.__version__)"
```